Claude Haiku 4.5, when it serves as the executor for the Claude API's beta advisor tool, applies the tool's default guidance conservatively. The executor is the faster model doing the task, and it can consult a higher-intelligence advisor model mid-generation. Haiku 4.5's restraint keeps its call rate appropriately low on research and lookup workloads. On coding workloads the same restraint gives up quality, because an early advisor consult there is reliably worth its cost.